`AnalyticsConnectorChatCoworkUnifiedMetrics` is an object in the Claude platform's organization Analytics API that describes a connector's use in Chat and Cowork unified on one day. Its `chat` field holds the connector's use in chat conversations, and its `sessions` field holds its use in Cowork sessions. Two related objects cover use recorded while members had Chat and Cowork unified turned on: `AnalyticsConnectorChatCoworkUnifiedChatMetrics` for chat conversations and `AnalyticsConnectorChatCoworkUnifiedSessionsMetrics` for Cowork sessions.